The Questrade MCP server, which the Claude marketplace lists as a plugin connecting Claude to a user's Questrade brokerage account, includes three tools whose names end in `_instruction`. Two of them start with `create_`, namely `create_order_instruction` and `create_option_instruction`. The third is `get_instruction`. The same listing says that users can discuss potential trades through conversation.